**Pulling tokens and spend for unified usage**

To charge departments for their Claude use, a FinOps developer at a manufacturer queries only the chat and Cowork products. Since the design department moved to the combined experience, its chargeback has shrunk to almost nothing.

The Cost and Usage API reports tokens and spend for the new unified Claude experience, the Enterprise feature that merges chat and Cowork, under its own product value: `chat_cowork_unified`. He can filter to that value with `products[]`, and his existing access key works.

The `chat` and `cowork` values still work, but they cover usage from members who didn't have the new unified Claude experience at the time. That explains the shrinking figure. For a full picture of Chat and Cowork costs across departments, his query needs all three values: `chat`, `cowork`, and `chat_cowork_unified`.